**Does the Code Modernization progress pane use an LLM to summarize status or fill in gaps?**

No model is called. The Code Modernization plugin's live progress pane, an early-access feature for Claude Code, gets its facts from files. It reads the phases and approval of the brief (the document that gets signed off) by pattern from the file itself. It takes verdicts from `VERIFICATION.json` exactly as the script that produces that file wrote them. When something cannot be read in one of these ways, the pane shows it as unknown and does not guess a value.